**Joining Versus Starting a Meeting in a React Native Zoom App**

The Zoom plugin, a partner-built Claude plugin in Anthropic's knowledge-work-plugins GitHub repository, helps with planning, building and debugging Zoom integrations. Its reference for the React Native Meeting SDK describes four high-level scenarios: a customer-facing mobile attendee app, a mobile host operations app, a kiosk-style controlled join flow, and a support/field workforce app. The first two make a useful pair, because one enters a meeting and the other starts a session, and each asks something different of the backend.

| | Mobile attendee app | Mobile host operations app |
|---|---|---|
| Who uses it | A customer-facing user on iOS or Android | An authenticated operator on mobile |
| What the person does | Joins meetings from an in-app schedule | Starts scheduled sessions |
| What the backend does | Provides a short-lived Meeting SDK JWT | Retrieves the host ZAK via Zoom APIs |
| What the app calls | `joinMeeting` | `startMeeting` |
| What goes with the call | The meeting number, plus the passcode when required | `zoomAccessToken` |

In the attendee case, the user opens the app and picks a meeting from the schedule it shows. The JWT (JSON Web Token) that the app needs comes from the backend and has a short lifetime. The passcode is conditional and accompanies the meeting number only when the meeting requires one.

The host case begins with an operator who has already been authenticated. Here the backend's job is to obtain the ZAK, a credential belonging to the host, by calling Zoom's APIs. The app then uses `startMeeting` with `zoomAccessToken` to begin the scheduled session.